`tool_search_tool_search_result` is the object that the Claude API's tool search tool returns for a completed search, nested inside a `tool_search_tool_result` block. It's used whether or not anything matched. When no tool in the catalog fits the pattern or query, the search hasn't failed: the object arrives as usual and its `tool_references` array has no entries.

```json
{
  "type": "tool_search_tool_result",
  "tool_use_id": "srvtoolu_01ABC123",
  "content": {
    "type": "tool_search_tool_search_result",
    "tool_references": []
  }
}
```